Students using a thesis-feedback tool often wander off for ten minutes between chapters. The tool keeps conversations in a message thread (Messages API beta, header `message-threads-2026-08-12`), which expires 5 minutes after its last request. The next continue request then returns a 404 with `thread_not_found`, and the code replays: it sends the full conversation from its own copy in a new create request.

This developer puts a `cache_control` breakpoint on each uploaded chapter's message block, so the saved history is full of them. Clean that up before replaying. Strip the breakpoints from the earlier messages and keep one on the last block.

The limit explains why this matters. A request with `thread` can carry at most 4 breakpoints, including a top-level `cache_control` and any on `system` and `tools`. A fifth returns a 400 `thread_unsupported_request`, so a replay carrying many old markers would fail.